**`/feedback`, `/bug` and artifacts with the HIPAA configuration**

`/feedback` and `/bug` are unavailable in Claude Code in the terminal once a Claude Enterprise organization has the HIPAA configuration applied, because feedback submission is off. Artifact publishing is off as well, so Claude can't publish an artifact from Claude Code. Both restrictions come with the HIPAA configuration in either form, the unified one or the earlier one for Claude Code (local mode) and Cowork (local mode).